**How do build results actually reach the fixer agents in the Claude Code Migration Kit if they aren't allowed to compile?**

Through numbered files on disk. The survey build prompt (`prompts/05-survey-build.md`) prefers `scripts/build_daemon.sh` as the referee, the process that runs the build and reports what failed. The human starts it once, with the project's build command in place of the placeholder:

```
./build_daemon.sh --cmd "[build command]"
```

From then on the script reruns the build whenever the tree changes, and each round's output lands in `migration/build-output-rN.txt`, a numbered file per round. Fixers consume those numbered output files and never run the compiler themselves.